**I'd like to schedule certificate renewal for our MCP tunnel and run it regularly, without writing my own expiry check. Is there a safe way to do that?**

Yes, the renewal command can do the check itself. For MCP tunnels on Claude Platform (research preview), add `--renew-before=720h` to `setup renew-cert`, the setup component command that issues a new server certificate:

```bash
docker compose run --rm setup renew-cert --output=dir:/path --renew-before=720h
```

The value `720h` equals 30 days. While the existing certificate has more than 30 days of validity left, the command is a no-op, so it is safe to run on a fixed schedule. Keep the flag in the scheduled job, because without it the default of `0` renews the certificate on every run.